An operator who plans only to redeploy an older self-hosted Claude Managed Agents release may still finish by restoring a database backup, and after a restore the timed deletion of idle sessions' `/workspace` files can remove needed work. Either release might also be the one that starts next. For these reasons, every rollback includes editing both releases' files, old and new, to switch off idle cleanup, regardless of the method chosen.